Custom tool search is a client-side alternative to the Claude API's built-in tool search tool. The developer defines a search tool of their own, runs whatever lookup logic they like when Claude calls it, and returns `tool_reference` blocks that name the matching tools. The API expands those blocks into full definitions just as it does for built-in search. This opens up methods such as embeddings or semantic search, which the built-in regex and BM25 variants don't offer.